# FAQ for AWS administrators: data retention and Claude Opus 5.6 on Amazon Bedrock

**We turned on Bedrock data retention to use Claude Fable. Does it affect Claude Opus 5.6?**
Yes. With retention already on, prompts sent to Claude Opus 5.6 and its responses are retained as well.

**How wide is the scope of that setting?**
It covers the whole AWS account in every region where you set it. An individual project can also carry a setting of its own.

**Is there a route to zero data retention for this model?**
Eligibility for Enterprise Frontier Safeguards on Amazon Bedrock can qualify your own use of Claude Opus 5.6. Ask AWS to verify that zero data retention is active on your account before relying on it. The Cyber Verification Program has its own requirements.

**Must we create an Amazon S3 bucket for that?**
No bucket is required. Accounts that already have one connected should find out from AWS whether it receives Claude Opus 5.6 data.

**We need zero data retention, and confirmation hasn't arrived. Which model should we run?**
Remain on Claude Opus 5.5. The signal to upgrade is confirmation of your account by your AWS or Anthropic account team.

**What is different in AWS GovCloud (US)?**
Claude Opus 5.6 is available there exclusively with zero data retention, for customers who are eligible for Enterprise Frontier Safeguards. You do not configure Enterprise Frontier Safeguards to obtain the model. Direct the question of whether your account can use it to your AWS account team.